A hobbyist paying the AWS bill out of her own pocket wants the cheapest way to try the coding agent, while her friend at a startup wants a bigger container. The infrastructure README of anthropics/riv2025-long-horizon-coding-agent-demo, the archived AWS re:Invent 2025 demo, has an example for each.

For her, the main lever is `useFargateSpot=true`, which switches to Fargate Spot instances; the README describes them as 60% cheaper. Its cost-optimized example also shrinks the container and shortens log retention:

```bash
cdk deploy \
  -c useFargateSpot=true \
  -c cpu=1024 \
  -c memory=4096 \
  -c logRetentionDays=3
```

For her friend, the production example raises CPU to 4096 units (1024 units equal 1 vCPU) and memory to 16384 MB:

```bash
cdk deploy \
  -c projectName=claude-code \
  -c environment=prod \
  -c cpu=4096 \
  -c memory=16384
```

Despite the `prod` label, the repository itself is not a production-ready template.